**First time wiring Claude into a PHP project! What shows up in my tool's `run` function, and what am I supposed to give back?**

An array comes in and a string goes out. In the beta tool runner of Anthropic's PHP SDK, the `run` closure of a `BetaRunnableTool` has the shape `fn (array $input): string`. Claude's arguments are keyed by parameter name, so a parameter called `a` is read as `$input['a']`. Anything that isn't already text must be turned into a string. Cast a number:

```php
run: fn (array $input): string => (string) ($input['a'] + $input['b']),
```

Encode structured data with `json_encode`:

```php
run: fn (array $input): string => json_encode([
    'temperature' => '20°C',
    'condition' => 'Sunny',
]),
```

The returned string becomes a single text content block in the tool result.